Memory stores are supported by both kinds of ready-made self-hosted worker for Claude Managed Agents (beta): the `ant` CLI worker and the SDK workers. The difference lies in sync. The `ant` CLI runs with default sync settings, while the SDK workers for Python, TypeScript, and Go make sync configurable.